Cash & Finance is the section of the Business Pulse report that covers cash, revenue to date and money owed by customers, according to the business-pulse output template in Anthropic's Small Business plugin. It reports the cash balance with its week-over-week (WoW) change, month-to-date (MTD) revenue against last month, and outstanding accounts receivable (AR) across a count of open invoices. A further list headed "Overdue > 30 days" names each customer with the amount and the number of days overdue.